A platform engineer at a game studio worries that developers will undo his desktop configuration by editing their own Claude Code settings. He has started writing a script that resets those files every night.

For one class of keys in Claude Desktop on 3P, the script is unnecessary. Always-applied configuration keys are passed directly to the Claude Code process as environment variables or launch options, and they take effect on every Code session. User-level Claude Code settings cannot override them, and neither can a separately deployed `managed-settings.json`.

Individual keys have exceptions, so he should check each one he depends on. A separately deployed Claude Code managed-settings file that sets `skipWebFetchPreflight` takes precedence over the desktop key of that name, for example, and managed settings that set `CLAUDE_CODE_AUTO_MODE_MODEL` can take priority over `autoModeClassifierModel`.